Terraform state for a customer-owned Google Cloud bucket in Enterprise Frontier Safeguards (EFS, in beta) has to stay with the setup file that you applied. Without that file, Terraform plans to destroy everything the state still holds, and `prevent_destroy` no longer stops it. The warning matters while you stop using the bucket, where the intended cleanup removes only Anthropic's grants. Keep the file alongside its state throughout that work.